`limit`, as passed to `client.beta.organization.users.list(limit=10)` in the Python SDK, is a page size. The call belongs to the Claude Admin API, which manages an Anthropic organization, and it returns an iterator over the organization's members. That iterator fetches further pages by itself as the loop advances, so a value of 10 does not hold the total to ten members. Python SDK releases from August 26, 2026 on include `client.beta.organization`.

```python
for user in client.beta.organization.users.list(limit=10):
    print(f"{user.id}: {user.email} ({user.role})")
```